An engineering manager, Ingrid, is listing which of her team's Claude Code setups will still work hands-off next spring. One colleague experiments with a non-Claude model, another sits behind an older proxy, and a third works in a different cloud region.

All three should look at auto mode, in which a classifier checks actions before they run. From February 16, 2027, in sessions without the server's checks, the user approves the actions auto mode would check, or Claude Code denies them. Such sessions include:

- Sessions with a non-Claude model, which Anthropic doesn't support
- Sessions behind a gateway that doesn't forward what the checks need
- Sessions in a region that doesn't have the checks yet

For the proxy case, Ingrid can ask the gateway's admin to pass requests and responses through unchanged so that the checks reach the session.